# Troubleshooting: a plugin scan reads `warn`, or changes to `fail` later

These entries apply to the Plugins API for Claude Enterprise organizations with content scanning turned on. Content scanning is a claude.ai organization setting that checks newly stored plugin versions and reports the outcome in a version's `content_scan` field.

## A version that failed its scan now reads `completed` with `warn`

**Likely cause.** Someone allowed it in claude.ai. Organization owners can allow a version whose scan failed, and so can members whose custom role can manage **Libraries**. The API can then report the scan as `completed` with `warn`, carrying the `reason` from the failed scan.

**Effect.** For as long as the API reports it that way, the version is treated like any other `warn`. Members can be served it, and a request to make it the served version is permitted.

## You cannot tell whether a `warn` was an override

**Explanation.** No part of the response marks a version as allowed. A `warn` has two possible origins: the scan issued a warning, or the scan failed and a person allowed the version. Comparing responses from before and after an allow action will not always help either. When the scan already read `warn`, allowing the version leaves `content_scan` as it was.

## Members lost a plugin although nobody uploaded anything

**One possible cause.** The served version stopped being allowed. At that point the API goes back to reporting the verdict of the version's newest completed scan. If that verdict is `fail` or `unknown`, the plugin is withheld from members, and an earlier version is not served in its place.

**Check.** Read the served version and look at its `assessment`:

```http
GET /v1/organizations/plugins/{plugin_id}/versions/{version}
```